A brewery's operations agent, built on the Claude API with `claude-opus-5-6`, can order malt, log tank temperatures, look up recipes and do two dozen other jobs. The developer wanted every function's arguments to be exact and locked all of them down. Now the request fails with `Schema is too complex for compilation.`

The setting involved is strict tool use, part of Claude's structured outputs, which is turned on per tool with `strict: true`. When a request returns that error or hits the complexity limits, the first strategy to try is marking only critical tools as strict. A malformed malt order spends money on the wrong thing, so the ordering tool keeps `strict: true`. A recipe lookup with one simple argument can drop it and rely on Claude's natural adherence to the schema. Flattening nested structures and splitting requests come later, if this step isn't enough.